**`oauth2_authorization_code` and `mcp_oauth` credentials in Claude Tag events**

For a Claude Tag credential of type `oauth2_authorization_code`, a sign-in or an automatic renewal records `ccr_agent_proxy_credential_rotated` in the Activity Feed. That event has no Bundle ID, and the credential keeps its `id`. An `mcp_oauth` credential is handled differently: for a sign-in, the feed records that one credential was created and another was deleted. The Claude Tag API is in beta and available to Claude Enterprise organizations only.